**Q: We want a support bot that can draw on our help content. Does Anthropic publish an example of that on the Claude API?**

Look at the Customer Support Agent quickstart in Claude Quickstarts, the GitHub repository anthropics/claude-quickstarts. It is a customer support agent powered by Claude, and it demonstrates how to use Claude's natural language understanding and generation capabilities to create an AI-assisted customer support system that has access to a knowledge base. Like the other quickstarts, it is meant as a foundation that you build upon and customize for your specific needs. You need a Claude API key to use it.